**Q: If I switch on skill and plugin scanning tomorrow, could it block the plugins my team already relies on every day?**

It won't. Skill and plugin scanning, Claude's Enterprise check for malicious content in third-party skills and plugins, doesn't apply to anything that was already in your organization before scanning was turned on. Those existing skills and plugins keep working, so enabling the feature stops nothing you already use. The flip side is that turning it on doesn't review your existing collection. From that point, scanning applies automatically to every new skill and plugin upload or edit in your organization.